`cannot be mixed with other content` is part of a 400 `invalid_request_error` message from the Claude Messages API. It appears when a tool result has text, an image, or a document beside `tool_reference` blocks. Remove the other blocks so that the result's `content` holds only the `tool_reference` blocks. With async tools, a running result (one with `status: "running"`) or a late result (one sent after the call's first result) gets a different error instead: "a `tool_result` that holds a `tool_reference` block".